A sales operations lead assembles proposals from three kinds of work: research on the web, reading internal files, and pricing by fixed rules. She asks whether each job could go to a separate agent that has only the tools for that job.

`CMA_coordinate_specialist_team.ipynb`, a Claude Managed Agents notebook in anthropics/claude-cookbooks, builds such a heterogeneous team with the `multiagent` coordinator config. A coordinator runs three specialists with scoped toolsets to assemble a sales proposal: a web-search researcher, a file-reading librarian and a rules-based pricer.

The notebook covers the `multiagent` field and the `thread_created` and `thread_message_received` event types, and it explains why per-role tool scoping matters. The roster also has an `advisor` entry, which the coordinator consults before writing.